**Q: break-trace: what steps, in what order?**

Three steps. The break-trace skill, part of the GL Reconciler plugin in Anthropic's anthropics/financial-services repository, calls them its trace path for a reconciliation break, which is a mismatch between the general ledger (GL) and the subledger:

1. **Pull the GL side.** Fetch the journal entry or posting behind the GL line through the internal-gl MCP.
2. **Pull the subledger side.** Fetch the matching transaction through the subledger MCP.
3. **Diff the attributes.** Line the two records up and look for the attribute that differs, which is usually the cause.

Both records are fetched before any comparison, and the result feeds a one-sentence root-cause statement.